Every attempt to enter a Zoom meeting from Noor's Unreal product demo ends in a 401. She is a backend engineer, and her teammates on the client side are asking whether the fault is theirs or hers.

The fast decision tree in the Meeting SDK Unreal preflight runbook, part of the Zoom plugin in Anthropic's knowledge-work-plugins repository, has a line for this symptom:

```
401/signature errors -> backend signature claims/time skew/app credentials mismatch.
```

That gives three places to look. One is the claims in the Meeting SDK signature/JWT, which the runbook says is generated on the backend. Another is time skew, meaning clocks that disagree. The third is a mismatch in the Meeting SDK app credentials, the Client ID and Secret. Noor inspects the claims her server puts in the signature, checks for time skew, and confirms that the right app's credentials are in use.